**I'm writing my first Claude Code plugin command, and it creates tasks through an MCP server. What should it do if the user forgets a field?**

It should catch the gap before calling the tool and ask the user for the missing data. The tool-usage guide in the mcp-integration skill of Anthropic's plugin-dev toolkit recommends validating parameters in the command before any MCP (Model Context Protocol) tool call. Its example checks three things: the title is not empty, a workspace ID is provided, and the due date is in YYYY-MM-DD format. Once validation passes, the command calls the tool and handles tool errors gracefully.

```markdown
Steps:
1. Check required parameters:
   - Title is not empty
   - Workspace ID is provided
   - Due date is valid format (YYYY-MM-DD)
2. If validation fails, ask user to provide missing data
3. If validation passes, call MCP tool
4. Handle tool errors gracefully
```